# Runbook: pointing an existing Compliance Access Key at the Plugins API

**Applies to:** Claude Enterprise organizations that already hold a key with `read:compliance_org_data` and want to read plugin data with it.

**Why it works.** `read:compliance_org_data` belongs to the Compliance API, where it covers organization metadata (names, types, roles, and groups) and effective settings. The Plugins API honors it on all of its `GET` endpoints for as long as the Compliance API is on. A Compliance Access Key therefore reads plugins with no second key. Writes and marketplace validation stay out of reach.

**Step 1: send a test read.**

```http
GET /v1/organizations/plugins
x-api-key: <your key>
anthropic-version: 2026-10-21
```

A key that has no organization of its own must add the `organization_id` query parameter.

**Step 2: plan for the Compliance API being off.** In that state, a `GET` fails with `400` when the key carries `read:compliance_org_data` and lacks both `read:plugins` and `read:org_audit`. A key without its own organization behaves differently: each of its requests gets `404`.

**Step 3: consider the alternative read scope.** `read:org_audit` is the read-only scope meant for security-audit integrations. It opens the same Plugins API `GET` endpoints, archive downloads included, along with the read endpoints of User management and the Compliance API. It shares the same limits: no writes, no marketplace validation.

**Step 4: record what the key can see.** Either scope, and `read:plugins` as well, can download the files of plugins that members keep in personal marketplaces. Some of those files do not appear in claude.ai's admin settings. The Compliance API Activity Feed may log such a download, but an entry is not guaranteed.